At a regional furniture retailer, Microsoft administration is handled by Ingrid, a Microsoft Entra Global Administrator who has no Claude account. The merchandising team wants Claude to search their OneDrive and Teams content, which needs her approval. She can authorize the Microsoft 365 connector for Claude entirely from the Microsoft side, through manual setup in Microsoft Entra ID.

Manual setup fits two cases: the Global Administrator lacks a Claude account, or the app install and permissions setup needs troubleshooting. Ingrid adds the connector apps and grants admin consent directly.

The process adds two service principals to the tenant: M365 MCP Client for Claude and M365 MCP Server for Claude. Each one establishes a service-level identity for one of the two app registrations, which allows it to access and interact with the organization's data and resources through the Microsoft Graph API.